A model ID like `global.anthropic.claude-opus-4-6-v1` identifies Claude Opus 4.6 on Amazon Bedrock. In the Anthropic Java SDK (major version 2 for the `bedrock-runtime` endpoint), it goes into `MessageCreateParams`, which `client.messages().create(params)` submits. For the request to reach Bedrock, the client must be built with a Bedrock backend, supplied by the `BedrockBackend` class.

```java
import com.anthropic.client.AnthropicClient;
import com.anthropic.client.okhttp.AnthropicOkHttpClient;
import com.anthropic.bedrock.backends.BedrockBackend;
import com.anthropic.models.messages.MessageCreateParams;
import com.anthropic.models.messages.Message;

void main() {
    AnthropicClient client = AnthropicOkHttpClient.builder()
        .backend(BedrockBackend.fromEnv())
        .build();

    MessageCreateParams params = MessageCreateParams.builder()
        .model("global.anthropic.claude-opus-4-6-v1")
        .maxTokens(1024L)
        .addUserMessage("Explain a hash map in one paragraph.")
        .build();

    Message response = client.messages().create(params);
    response.content().stream()
        .flatMap(block -> block.text().stream())
        .forEach(textBlock -> IO.println(textBlock.text()));
}
```